**Walkthrough: registering a subagent and granting it a later scope**

Every agent and subagent of a self-hosted Claude Managed Agents deployment needs its own Keycloak user, because Keycloak doesn't check the `agent_id` in workload authorization grants. In this example the deployment's issuer URL is `https://agents.example.com`, and the operator has supplied a new subagent's ID and scopes.

1. Add a user, and put it in no group.
2. On **Role mapping**, assign only the roles of the subagent's scopes. Keycloak's own `default-roles-` role can stay.
3. On **Identity provider links**, link the deployment's provider. Enter the agent ID as **Username** and the grant's `sub` as **User ID**.

The `sub` swaps `https` for `wimse` and adds a path:

```text
wimse://agents.example.com/issuers/default/agent/<agent ID>
```

When the operator gives a tenant ID for the agent, it replaces `default`:

```text
wimse://agents.example.com/issuers/<tenant ID>/agent/<agent ID>
```

Existing agents are registered during the first setup. New ones are registered after the operator has set up their server, and until then the deployment can refuse to save an agent that names the MCP server.

A month later the MCP server gains a scope that this subagent needs. Once the scope's role and client scope exist and the client scope is on the deployment's client, the administrator assigns the role to the user that the subagent already has. This step applies only to scopes added after the first setup.

The role removal test comes next. It uses a test agent whose user holds every scope's role. Each role is removed alone, the agent calls a tool that needs it, and the session's deployment log must contain `did not accept`. After the role is restored, the same call must work. The test user is deleted afterward.